**Running a Python tool loop that summarizes itself at 5,000 tokens**

To have an agent loop compress its own history at a 5,000-token trigger, build the runner with a compaction setting and step through the turns with a `for` loop.

```python
runner = client.beta.messages.tool_runner(
    model=MODEL,
    max_tokens=4096,
    tools=tools,
    messages=messages,
    compaction_control={"enabled": True, "context_token_threshold": 5000},
)

total_input = 0
for message in runner:
    total_input += message.usage.input_tokens
```

This code needs the Anthropic Python SDK 0.74.1 or later and follows the November 24, 2025 Claude Cookbook tutorial, which prefers server-side compaction on Opus 4.6. The argument doing the summarizing work is `compaction_control`.